After Marisol, a logistics planner, brought her claude.ai projects into Claude Desktop on third-party (3P), Claude in Chat couldn't read the files in one project's folder. She brought the project over a second time, and nothing changed.

A claude.ai import puts a folder on each project it brings, but in Chat, Claude can't read that folder until it is added to the project again. Importing again doesn't make it readable. Marisol does this once per imported project:

1. On the project's page, click **Add** next to **Folder**, and select **Choose a folder** if the menu shows it.
2. Under **Recent**, note the path of the project's dimmed folder.
3. Select **Choose a different folder**, go to that path, and select the folder.
4. Start a new conversation in the project, where Claude can read the files.

An administrator can also limit which folders Claude reads.